For a smart-thermostat support service, the agent server runs as pods in a cluster. A developer has just generated `agent-identity/signing-key.pem` on a workstation and is considering baking it into a custom image.

A Kubernetes deployment of self-hosted Claude Managed Agents takes the key as a secret instead. This key signs agent identity tokens, the short-lived JWTs that tell an MCP server or gateway which agent is calling. Create the secret in the `cma-server` namespace:

```bash
kubectl -n cma-server create secret generic cma-agent-identity --from-file=agent-identity/signing-key.pem
```

The server chart then has to be told the secret's name. In the chart's values file, set `server.agentIdentity.secretName` to `cma-agent-identity`. Issuer setup continues with the `agent_identity` section of the settings file, and on Kubernetes it ends with the procedure for applying a change to the settings file.